**Retention for conversations that begin as tasks**

With Unified Claude (one tab for chats and tasks) in Claude Desktop on third-party platforms (3P), new conversations from the home screen begin as tasks. An admin who relies on `chatSessionRetentionDays` for automatic deletion of idle sessions therefore needs a second key, one that applies to all tasks. Its older name, `coworkSessionRetentionDays`, is the one to use on a Claude apps gateway and in app versions before 19.28495.0. Otherwise, the key to set is `taskSessionRetentionDays`.